An engineer sizing hardware for a code-review service assumes that each self-hosted Claude Managed Agents server handles at most 128 turns together. A load test, in which reviewer agents hand work to helper agents, shows more than that.

With `store.backend: postgres`, `scheduler.max_concurrent_turns` (default `128`) is the most turns one server runs at once, but the server also keeps extra slots that only subagent turns can use. The number of these slots is a quarter of the setting, and never fewer than `4`. At the default, a server can run 128 turns plus 32 subagent turns. A setting of `40` gives 10 extra slots, and a setting of `8` gives 4 because of the floor.

Agents started by dynamic workflow runs add to the picture. They have a separate limit of the same size as `scheduler.max_concurrent_turns`, so 128 at the default. The capacity plan should include all three numbers.